"Independent processor for Microsoft" describes Anthropic's position in Claude in Microsoft Foundry. Customers who reach Claude this way are subject to Anthropic's data use terms, found at https://www.anthropic.com/legal, and the safety and data commitments come from Anthropic. One precaution applies to customers with data retention or HIPAA requirements: they should read the guidance titled Data handling on Claude in Microsoft Foundry before any data is sent.